A translator's invoicing tool manages its timed agent jobs from Python, and a new contractor must now port one call to a shell script. He reads the Python line by line, finds no beta flag anywhere, and assumes none is needed.

The flag is there, just out of sight. Scheduled deployments in Claude Managed Agents, which run an agent on a recurring cron schedule, are a beta feature that requires the `managed-agents-2026-04-01` header. The SDK sets it automatically for `client.beta.deployments.*` and `client.beta.deployment_runs.*` calls, which is why the Python never mentions it. Curl has no such help, so the contractor's request to `https://api.anthropic.com/v1/deployments` has to carry the header explicitly:

```bash
-H "anthropic-beta: managed-agents-2026-04-01"
```

The Python code can stay as it is.